**I'm mapping out what Claude can call in Perspective AI. What are the tool names for automations and for digging through conversations?**

The Perspective AI connector includes five automation tools: `automation_create`, `automation_delete`, `automation_list`, `automation_test` and `automation_update`. Automations are what you set up to send results to Slack, HubSpot, Gmail or a webhook, and Claude can permanently delete them. For working across interviews, there are three tools with the `conversations_` prefix: `conversations_search`, `conversations_explorer` and `conversations_data_analysis`. The connector's listing says Claude can search across every conversation and run aggregate analysis without exporting anything.